# Decision Guide: Which Endpoint and Credentials for the Claude Messages API on AWS or Google Cloud

The platform that a team uses determines the URL, the authentication and the place where a workspace ID goes. In curl, the three forms below all send `-H 'Content-Type: application/json'` and `-H 'anthropic-version: 2026-10-21'`.

| Platform | Authentication | Workspace ID in the example |
|---|---|---|
| Amazon Bedrock | AWS SigV4, service `bedrock-mantle` | Not sent |
| Claude Platform on AWS | AWS SigV4, service `aws-external-anthropic` | In a header |
| Google Cloud (Anthropic managed) | Bearer token from `gcloud` | In the URL path |

**If you use Claude Platform on AWS**, post to `https://aws-external-anthropic.$AWS_REGION.api.aws/v1/messages` and add these options:

```bash
--aws-sigv4 "aws:amz:$AWS_REGION:aws-external-anthropic" \
--user "$AWS_ACCESS_KEY_ID:$AWS_SECRET_ACCESS_KEY" \
-H "x-amz-security-token: $AWS_SESSION_TOKEN" \
-H "anthropic-workspace-id: $ANTHROPIC_AWS_WORKSPACE_ID"
```

**If you use Amazon Bedrock**, the same three kinds of credential apply: access key, secret key and session token. What differs is the host and signing service (`bedrock-mantle`), the path (`/anthropic/v1/messages` instead of `/v1/messages`) and the model ID (`anthropic.claude-opus-5-5` instead of `claude-opus-5-5`). The Bedrock example has no `anthropic-workspace-id` header.

**If you use Google Cloud (Anthropic managed)**, both the project and the workspace ID are segments of the address:

```
https://claude.googleapis.com/v1/projects/$ANTHROPIC_GOOGLE_CLOUD_PROJECT/locations/global/workspaces/$ANTHROPIC_GOOGLE_CLOUD_WORKSPACE_ID/invoke/v1/messages
```

Authentication there is one header, filled with an access token that `gcloud` prints:

```bash
-H "Authorization: Bearer $(gcloud auth application-default print-access-token)"
```

The two AWS options are easy to confuse because their signing method matches. The host name tells them apart: `bedrock-mantle` belongs to Amazon Bedrock, and `aws-external-anthropic` belongs to Claude Platform on AWS.